# Three files the ip-legal takedown skill writes, compared

The takedown skill in the ip-legal plugin of Anthropic's claude-for-legal repository saves different records depending on whether the user is sending a DMCA notice (`--send`) or triaging one received (`--respond`).

| File | Mode | When it is written |
|---|---|---|
| `<matter-folder>/takedown/<slug>/notice-v<N>.md` | send | after the plain-text preview has been revised in chat |
| `<matter-folder>/takedown/<slug>/submission.md` | send | after the notice is submitted |
| `<matter-folder>/takedown/inbound/<slug>/triage.md` | respond | as the fourth and last step |

The notice file faces outward. It holds content ready to paste into a service provider's DMCA intake form or send to its designated agent. A .docx is an alternative where the provider accepts it, although most take pasted text or web-form submission.

The submission file is a log of what was sent. It names the service provider and the designated agent's address or web form URL, and gives the submission date, any confirmation ID returned, the targeted URLs, a counter-notice watch date (generally 10–14 business days) and the refreshed legal hold.

The triage memo faces inward. It follows three earlier steps: reading the incoming §512(c)(3) notice, assessing it, and presenting four options with one recommended in two sentences of rationale. Its template has parts for the notice, assessment, options, deadlines and immediate actions, the last being a checklist for legal hold, business impact, matter log and assigned counsel. The memo is marked attorney-client and/or work-product material, so it stays inside the privilege circle and must be scrubbed before being attached to a counter-notice submission. It is headed "READ FOR TRIAGE, NOT OPINION," and the recommendation carries the tag `[SME VERIFY: counsel to confirm before executing]`.